The test stage, also called CI (continuous integration), quickly becomes the most painful bottleneck for engineering teams in the middle of an AI-native transformation, in the experience of Anthropic Deputy CISO Jason Clinton. At Anthropic, once most developers were using agentic coding tools and running several agents at a time, the team could move only as fast as humans could review code. Anthropic accelerated review by combining automated agentic reviews with deterministic ones and reserving human review for regulated or truly critical code.